`supplier-quote-request` performs the closing step of Chain 5, the claude-for-manufacturing plugin's path from a supplier-caused escape to an alternate source, when it receives a supplier-caused flag. It takes four actions in order:

1. Check the gate: without an `approved` state there is no outbound package.
2. Verify the revision against the ERP item master, where a mismatch is a hard stop.
3. Flag single-source risk.
4. Note requalification lead time.